**Q: Does "one change per round" mean one edit? And can I sneak in two other small fixes while I'm there? I'm hill-climbing a Claude-powered app on an eval.**

One change means one hypothesis about why cases fail, delivered in one patch that is kept or reverted whole. The patch may touch many places. A root fix that rewrites a prompt section and adjusts related text elsewhere is still one change, provided all of it serves the same hypothesis.

Unrelated fixes don't belong in that patch, so leave the other two out. The single exception is a breadth pass, a round that deliberately bundles fixes for gaps that are each too small for the eval to measure alone.